Zoom's retry behavior for webhooks is summarized in one line of the Zoom plugin's webhooks subscriptions reference: "Zoom retries failed webhooks (5xx responses) up to 3 times". A failed webhook there means one that the receiving endpoint answered with a 5xx status code. The reference belongs to the partner-built Zoom plugin in Anthropic's `knowledge-work-plugins` repository and places the statement in its guidance on testing webhooks.